**Q: We run Claude Code through Google Vertex AI. I heard that tool search came back there, but only for some models. Did I hear correctly?**

You did. Claude Code 2.1.221 re-enabled tool search on Google Vertex AI, and the change has a model condition: it applies to Claude 4.5-generation and newer models. A Vertex AI session on a model from the Claude 4.5 generation or a later one is covered by the change. Models older than the 4.5 generation are not included in what 2.1.221 re-enabled.